**Briefing: the article "Agent identity in Claude Tag: a new access model for autonomous, team-wide AI"**

*Author.* Noah Zweben, a member of technical staff on the Claude Code team, wrote the article.

*Subject.* The piece explains how Claude Tag, which puts Claude in shared Slack channels, handles access to tools. In "single player" AI, one person chats with one assistant that uses that person's accounts. In "multiplayer" AI, Claude works with many people in a channel and holds its own admin-provisioned accounts, tied to the workspace or channel. Anthropic names this arrangement agent identity and describes it as the foundation on which Claude Tag's access model rests.

*Central claim.* According to Anthropic, moving from single-player to multiplayer AI in products like Claude Tag is what makes long-running, team-based work possible. The article says agent identity keeps Claude's tool access "broad enough to be useful, but scoped enough to be secure at enterprise scale."

*One item on the roadmap.* Among the plans the article lists for the future is just-in-time credential grants. The stated purpose is to let a user sign off on a single sensitive action when it comes up, without permanently enlarging what the agent is allowed to reach.